**Timeline of an inquiry in the customer-inquiry-intake skill**

The customer-inquiry-intake skill in the Claude for Manufacturing plugin handles a customer's request for quotation (RFQ) over days, because the RFQ-to-quote chain does not run in one sitting. It treats each inquiry as resumable state.

**On arrival.** Steps 1–6 of the skill run. They produce the intake form, drafted questions for the customer and a provisional recommendation on whether to bid. If the RFQ revises an earlier one, the skill tells Claude to detect that and link the two instead of creating a duplicate inquiry.

**While answers are pending.** The chain pauses. According to the skill, this wait often lasts days and is usually the longest single stretch in quote turnaround.

**When answers arrive.** They re-enter at step 2, extraction, and the recommendation is re-scored. Answers use the same mechanism as a revised RFQ: they revise the existing inquiry and do not start a new one.

**If the answers flip the recommendation.** Claude is told to re-score and to say plainly that the recommendation changed and why. The skill's reasoning is that a recommendation that silently reverses between readings is worse than either version.

**If the customer never answers.** After the configured interval, the skill surfaces the inquiry as stale, with the provisional recommendation and the open questions attached. The inquiry remains open, since "a timeout is never a decline." The skill also forbids letting it go quiet, because inquiries that age out unnoticed are how the plant's unbid book, its pile of RFQs that never received a bid, grows.